Claude, Anthropic's consumer product, carries an age requirement: it is only available to people over 18 years. The requirement comes up at sign-up, because a person setting up a Claude account needs to confirm being 18 or over as part of that setup. People under 18 are not eligible to use the product.